A hook in Claude Code fires when Claude Code reaches a lifecycle event. What it runs can be your script, an HTTP request, an MCP tool call, a prompt, or a subagent. Hooks are the extension for automation that must run on every matching event, with no need to ask for it. Running ESLint after every file edit is a typical use.